# Study notes: three boundaries redrawn in the Claude Code 2.1.268 changelog

Three entries under Claude Code 2.1.268 concern scope: which networks, which files and which notes are within reach.

## Network boundary: the Claude apps gateway

Administrators gained the managed setting `gatewayInternalNetworks`. It lets them allow `/login` to a Claude apps gateway on a public IPv4 block that belongs to their own organization. The release also added two gateway warnings:

- a startup warning when `access_control.allow_cidrs` is empty;
- a one-time warning the first time a request arrives from a public address.

## File boundary: local Cowork sessions

This change applies to local Cowork sessions set to skip all approvals. In those sessions the Artifact tool used to read certain local files without asking. It now refuses in two cases: when the file is outside the session's folders, and when the file is behind a symlink, a link that points to another location.

## Memory boundary: Claude Tag in Slack

Claude Tag's memory in public channels was split by channel. Every public channel keeps its own notes, and Claude no longer recalls notes that it saved in other public channels. Workspace notes are the exception and stay shared.

## Direction of each change

The gateway setting gives administrators a way to allow something. The Cowork and Claude Tag changes both narrow what Claude reaches, one for local files and the other for channel notes.